**Showing Claude the Output You Want**

Constraining with examples is a prompting technique for getting consistent output from Claude. The developer places a sample of the desired output directly in the prompt, and Claude follows that sample when it writes its answer. An example of the output is more effective than abstract instructions about the format, so a developer who is drafting a long description of a layout is better served by showing the layout.

A prompt built this way has four parts in order. It opens with the role and the task. Next comes the input, wrapped in tags. The line "Output following this example format:" then introduces the sample structure. The last line names the items to process and points back to the sample with the words "using this format."

Anthropic's market intelligence prompt has this shape, shortened here to two fields:

```text
As a Market Intelligence AI, your task is to analyze data about our competitors. Here is our competitor data:
<data>
{{DATA}}
</data>

Output following this example format:

<competitor>
  <name>Rival Inc</name>
  <overview>A 50-word summary.</overview>
</competitor>

Now, analyze AcmeGiant and AcmeDataCo using this format.
```

`{{DATA}}` marks the place where the competitor data goes. The sample describes a placeholder company, Rival Inc, and appears only once, although two companies are requested. In the response shown with the full version of this prompt, there are two `<competitor>` blocks with identical structure, one for AcmeGiant and one for AcmeDataCo. One sample can therefore set the format for several items.